**Troubleshooting: Update Project Tags rejects a key or value with HTTP 400**

*Applies to:* `POST /v1/organizations/apps/projects/{claude_project_id}/tags` in the Claude Admin API, in beta for eligible Claude Enterprise organizations.

Start with `error.details.error_code` in the response body, which names the specific cause. A tag key is one of the organization's named keys, and a key can have a list of values, some active and some archived.

**`unknown_tag_key`**
A name in `tags` doesn't exactly match the `key` of any of the organization's tag keys. Matching is case-sensitive, so `Team` won't match a key named `team`. Correct the spelling and letter case.

**`tag_value_not_on_list`**
This tag key takes only its active listed values, or the value the project already has, and you sent something else. Add the value to the list before retrying. If the value is on the list but archived, it must be made active again in claude.ai's settings.

**`tag_value_archived`**
This tag key takes any value except the archived ones on its list, and yours is archived. Only a project that already has the value can keep it. Choose another value.

**`too_many_unlisted_tag_values`**
This tag key takes any value, but it has reached its limit of different values that aren't on its list. Three ways out exist: reuse a value the key has had before, use another tag key, or have an owner switch the key to a list in claude.ai's settings and add the value to that list.

**Other codes**
The same field can also hold `cmek_key_disabled`, `invalid_tag_value` or `tag_key_archived`, all with status 400, or `sandbox_egress_restricted` with status 403. The general HTTP errors can occur here too.